**`TraceContextPropagator`, `PropagationContext`, `Activity`, `ActivitySource`: where each type lives**

`TraceContextPropagator` and `PropagationContext` belong to the `OpenTelemetry.Context.Propagation` namespace. C# code uses this pair to pass trace context to the Claude API when it sends requests without the Anthropic SDK. `Activity` and `ActivitySource` belong to `System.Diagnostics`: `Activity.Current` gives the active span, and an `ActivitySource` starts the application's own spans. The four types therefore need two imports.

```csharp
using System.Diagnostics;                  // ActivitySource, Activity
using OpenTelemetry.Context.Propagation;   // TraceContextPropagator, PropagationContext
```